**Failed Claude sign-ins have no code to protect, so I handle `error` first and skip the other checks. Fine?**

No, `error` comes last. Sign in with Claude (a beta feature, subject to change) expects every callback to be checked, so that you confirm it answers your own request. Begin with `state`, which must equal the value stored in this browser's session. Next is `iss`, the sign-in's issuer: after URL decoding it must be exactly `https://identity.anthropic.com/users`, even though the redirect arrives from `auth.claude.com`. Only then look for `error`, and if it's there, stop and tell the user that the sign-in didn't complete. When `state` or `iss` is absent or wrong, stop and redirect to an error page, which keeps the code from staying in the address bar.